The request body is where the `compact-2026-09-04` beta goes when an application reaches Claude through the InvokeModel API. That beta enables keep-tail compaction, in which early messages are condensed into a summary block while the last few turns stay verbatim. InvokeModel is the route by which the feature is available, with beta status, on Amazon Bedrock (bedrock-runtime).